Set beside Claude Mythos 5.1, Claude Fable 5.2 is the cheaper of the two. MTok means one million tokens.

| | Claude Fable 5.2 | Claude Mythos 5.1 |
| :---- | :---- | :---- |
| Input / output per MTok | $8 / $40 | $10 / $50 |
| Context | 1M | 1M |
| Max output | 128K | 128K |
| Thinking | Adaptive (always on) | Adaptive (always on) |
| Default effort | `high` | `high` |
| Knowledge cutoff | Jun 2026 | Jun 2026 |

Mythos 5.1 is available only to verified organizations.